A nightly job at a résumé-feedback service is meant to pull consumption and spending numbers into the company's finance warehouse. Its role can send messages to Claude, but both reporting calls are denied. Every statement in the role names the production workspace's ARN.

The reporting calls belong to the Usage and Cost Analytics API on Claude Platform on AWS, and each route has its own IAM action. `GET /v1/organizations/analytics/usage` requires `ListAccountUsage`, and `GET /v1/organizations/analytics/cost` requires `ListAccountCost`. Both are account-scoped, so specifying a workspace ARN on them has no effect. The job needs a separate statement:

```json
{
  "Effect": "Allow",
  "Action": [
    "aws-external-anthropic:ListAccountUsage",
    "aws-external-anthropic:ListAccountCost"
  ],
  "Resource": "*"
}
```

A job that reads only spending can drop `ListAccountUsage` and keep `ListAccountCost`.